**Q: I'm new to tool calling with Claude. My code ran the tool, and now I need to hand the output back through the beta Messages endpoint. What's the minimum I have to send?**

Send a `tool_result` content block (`BetaToolResultBlockParam`) in your request to POST `/v1/messages`. Only two fields are required: `type: "tool_result"` and `tool_use_id`, a string matching `^[a-zA-Z0-9_-]+$` that identifies the tool call you are answering.

```json
{
  "role": "user",
  "content": [
    {
      "type": "tool_result",
      "tool_use_id": "call_001",
      "content": "18 degrees and sunny"
    }
  ]
}
```

Everything else is optional. That includes `content`, which carries the tool's output, as well as the boolean `is_error`, `status`, `cache_control` and `toolset_name`. If you use the optional fields, note that `status` and `is_error` cannot be sent together on the same block.